A game studio's build engineer, Tomasz, wrote a check that stops Claude from running a command that wipes the shared asset cache. Two programmers switched the check off because it slowed them down, and the cache was wiped again.

The studio uses Claude Desktop on 3P (third-party), where such a check is a hook, something that runs at a set point in a session. An administrator can deliver a hook to every user in one of two ways: in Claude Code managed settings or in a plugin. With either route, the hook runs in tasks, chats, and local Code sessions.

For Tomasz the choice is managed settings, the route meant for a hook that users must not be able to turn off or change. A user's own `disableAllHooks` setting doesn't stop hooks delivered there, whereas it can turn off plugin hooks in a local Code session.